A site reliability engineer trimmed what his company's outbound proxy reports about Claude's requests, and the next morning a monitoring service began rejecting Claude's calls because a header it needs was missing.

He had configured Claude Tag's self-hosted Agent Proxy (public beta), which runs in the company's network for sessions in a self-hosted environment and sends Anthropic a check describing each HTTP or HTTPS request before forwarding it. Beyond `Authorization` and `Proxy-Authorization`, the proxy can be set to remove more headers. Anthropic then receives those headers' names but not their values. The same setting also removes them from the requests the proxy forwards, which is why the monitoring service never saw its header.

Removal suits headers the host can do without. For a header the host needs, redaction fits: the check carries `redacted-by-agent-proxy` in place of the value, while the host still gets the real one.